**Q: Claude Code regenerated our yarn.lock and a pile of test snapshots. Do those thousands of lines inflate the PR numbers on our Team dashboard?**

They shouldn't, because PR attribution skips files whose name or path looks auto-generated. PR attribution is how Claude Code's contribution metrics (public beta on Claude for Teams and Claude for Enterprise) find Claude-written code in merged pull requests. Examples of what it doesn't analyze:

* Lock files such as package-lock.json, yarn.lock, Cargo.lock, and similar
* Generated code, including Protobuf outputs, build artifacts, and minified files
* Build directories like dist/, build/, node_modules/, and target/
* Test fixtures, such as snapshots, cassettes, and mock data

Both your yarn.lock and your snapshots fall into these categories. The check relies on the file's name or path.